**Reading a `tool_name_conflict` error**

`tool_name_conflict` signals a clash of tool types over a single name. The Claude Messages API places it in `error.details.error_code` of a 400 error when a `tool_definition`, sent in a system message under the `inline-tools-2026-09-15` beta header, takes a name held by a different type of tool. Version upgrades are not clashes: a newer version of the same tool isn't regarded as another type, so it replaces the earlier definition without raising this error.